A junior associate is asked by a partner why a filing on a client's mark falls due when it does, and what exactly has to be done. He looks at the register of the `/ip-legal:portfolio` skill in the IP Counsel plugin of Anthropic's claude-for-legal repository. Each asset there has a `next_deadlines` list, which is computed and then refreshed when the skill runs with `--report` or `--audit`. Every entry has six fields:

```yaml
next_deadlines:
  - type: "§8 Declaration of Use"
    due_date: "[YYYY-MM-DD]"
    grace_end: "[YYYY-MM-DD or null]"
    basis: "5th-6th anniversary of registration"
    action: "File §8 Declaration of Use (or excusable nonuse)"
    status: "upcoming"
```

The `basis` field explains why the date applies, and `action` says what to do. Computed deadlines are reference only, so he confirms the date with the registry before advising the partner.